Recursive removal aimed at the top of a memory store would take every saved file with it. Consider this request:

```json
{
  "command": "delete",
  "path": "/memories"
}
```

The application should reject it. The same goes for any request to move or retitle that top directory, which shows up as a `rename` with `old_path` set to `/memories`. Claude's tool description already states that the directory cannot be deleted or renamed, and the rejection in your code matches that statement. The protected directory is the memory root of the Claude API memory tool, a client-side tool whose commands your application runs.